# The Default permissions of the Microsoft 365 connector

When a member of a Claude for Government organization signs in to the Microsoft 365 connector, Claude Desktop requests a set of Microsoft Graph delegated permissions, meaning permissions to act on that member's behalf. An administrator chooses the set in the **Access** picker on the Config page's **Microsoft 365** card. One permission is the minimum, and anything chosen needs to be added and approved on the Microsoft Entra app registration too.

Eight permissions carry the **Default** mark and are already selected when the card is first opened. All eight are read-only.

*Mail.* `Mail.Read` covers the member's own mail. `Mail.Read.Shared` covers that mail plus mail in mailboxes shared with the member.

*Calendar.* `Calendars.Read` reads the member's events. `Calendars.Read.Shared` reads events on the member's calendars and on shared calendars, and it finds free meeting times.

*Files and sites.* `Files.Read.All` reads the OneDrive and SharePoint files that the member can open. `Sites.Read.All` reads SharePoint site content and files that the member can open.

*Teams and meetings.* `Chat.Read` reads the member's Teams chats, and `OnlineMeetings.Read` reads the member's online meetings.

The picker governs what is requested, which differs from what is granted. Microsoft Entra grants every permission approved for the application, requested or not. Clearing a Default permission in the picker consequently leaves Claude able to read that content. Stopping the reads means revoking every permission that reads the content, including a `ReadWrite` one such as `Mail.ReadWrite`, or giving a group less read access.